Nightly imports at a seed-catalog company run through a Java service that asks Claude to tidy plant descriptions. For one bulk step, the developer wrote a `buildSpareClient()` helper, which constructs a whole second client just to change the address and the number of retries.

The Anthropic Java SDK handles this with `withOptions()`. Called on any client or service, it returns a version with modified settings that reuses the connection pool and thread pools already in place:

```java
AnthropicClient client = AnthropicOkHttpClient.fromEnv();

AnthropicClient clientWithOptions = client.withOptions(optionsBuilder -> {
    optionsBuilder.baseUrl("https://example.com");
    optionsBuilder.maxRetries(42);
});
```

The bulk step sends its requests through `clientWithOptions`. All other code keeps calling `client`, whose base URL and retry count stay as they were, since `withOptions()` never alters the object it is called on. The helper can be deleted.